# Common Misreadings of the AI Fluency for Students Course

These entries correct assumptions that a student might bring to AI Fluency for Students, a course on Claude Academy.

**"Being fluent means automating as much as I can."**
The course treats fluency as a matter of judgment. A fluent student thinks carefully about which tasks to automate and which tasks to leave unautomated. Choosing to keep a task in your own hands counts as a fluent decision just as delegating one does.

**"The course is only about schoolwork."**
Learning is one topic among several. The course moves through three stages in this order:

1. The 4D Framework comes first.
2. AI as a learning partner and AI as a career planning tool come next.
3. The meaning of being "the human in the loop" closes the course.

**"I can expect the human-in-the-loop discussion at the start."**
That discussion is placed last. The starting point is the 4D Framework, and the learning and career planning applications sit between the two.

**"AI Fluency is a nice extra for people who enjoy technology."**
The course presents it as a necessity. Its aim is to get students ready for a future where AI fluency is essential.

**"Fluent use just means good results, fast."**
Effective and efficient use make up half of the course's definition. AI Fluency also requires using AI ethically and safely.